A correctly spelled `"default"` can still be rejected as not being an array, and the date in the beta name explains why. In server-side fallback on the Claude API, this fragment needs the `server-side-fallback-2026-07-01` beta:

```json
"fallbacks": "default"
```

Sent with `server-side-fallback-2026-06-01`, it fails with the 400 error `fallbacks: Input should be a valid array`. A developer who keeps the 2026-06-01 beta should supply a list of fallback entries in place of the string.